**A "keep writing" button that sometimes throws**

A ski-resort brochure writer shows a "keep writing" button whenever Claude stops early. Most clicks work, but a few raise an exception because the code reads a token that doesn't exist.

The app combines Claude API message threads with Resumable Messages, the beta that continues a paused turn from a token, using the headers `message-threads-2026-08-12` and `resumption-2026-10-08`. A response on a thread might not get a token; enabling `resumption` is no guarantee of one. The code behind the button therefore needs to inspect `stop_details.resumption` before building a continue request. When a token is there, it resumes. When none is, it takes a separate no-token path instead of assuming that every early stop on a thread can be resumed.